**I have the ID of one deployment run in the Claude API beta. I assume it goes in a query string on the list endpoint, something like a filter. Is that how I fetch it?**

The ID belongs in the path. The Claude API beta has a dedicated operation for retrieving a single run, named Get Deployment Run:

```
GET /v1/deployment_runs/{deployment_run_id}
```

Replace `{deployment_run_id}` with the identifier of the run you want. The shorter path, `GET /v1/deployment_runs`, is a different operation called List Deployment Runs, which lists runs. For one known run, the endpoint to call is the one with `deployment_run_id` as its final path segment.